**Missed fires in Claude Code session-scoped tasks**

Session-scoped scheduled tasks in Claude Code have no catch-up for missed fires. If a task's time passes while Claude is busy with a long-running request, it fires once when Claude becomes idle, not once per missed interval. A recurring task restored when you resume a session likewise skips the runs it missed while the session wasn't running. Its next run is the first one due after you resume, and jitter, the timing offset Claude Code applies to scheduled runs, affects that run too.